**Reference table: the eight option-interaction patterns**

The Claude Security plugin for Claude Code includes a Configuration Interaction Audit, which examines config-file and CLI options for combinations that weaken security in ways the developer did not intend. It names eight patterns for Claude to check.

| Pattern | Definition |
|---|---|
| Fallback downgrade | A strict option is paired with a compat or legacy option whose path skips the strict check. |
| Master-switch shadowing | A broad "off" silently neuters a narrow "on" that the operator believes is active. |
| Normalization override | Configuration-loading code lets one option's value rewrite another's. |
| Precedence override | One internal variable is writable from two sources, and one source silently wins. |
| Mode crossover | Debug, test or maintenance options weaken enforcement when combined with normal serving options. |
| Split enforcement | A check is configured on one entry path while another option opens a second path to the same handlers without it. |
| Limit bypass | A limit is enforced on the primary path while another option enables an alternate path without it. |
| Feature collision | Two features are enabled independently, and the initialization or resource choices of one make the other unusable or unverified while its code stays reachable. |

Master-switch shadowing carries a condition of its own. When documentation says that the master switch reaches that far, the combination counts as known. When it does not, the combination is reported under class 2, the audit's class for inconsistent combinations, which are assignments that the program accepts without error, warning or documented description although the code requires them excluded.